Update Session, the beta Managed Agents operation, sets a session's title on Claude Platform on AWS with this complete curl call. It signs the request with AWS SigV4, adds the AWS session token, and names the workspace in a header. The region appears both in the hostname and in the signing string.

```bash
curl https://aws-external-anthropic.$AWS_REGION.api.aws/v1/sessions/$SESSION_ID \
    -H 'Content-Type: application/json' \
    -H 'anthropic-version: 2026-10-21' \
    -H 'anthropic-beta: managed-agents-2026-04-01' \
    --aws-sigv4 "aws:amz:$AWS_REGION:aws-external-anthropic" \
    --user "$AWS_ACCESS_KEY_ID:$AWS_SECRET_ACCESS_KEY" \
    -H "x-amz-security-token: $AWS_SESSION_TOKEN" \
    -H "anthropic-workspace-id: $ANTHROPIC_AWS_WORKSPACE_ID" \
    -d '{"title": "Order #1234 inquiry"}'
```